**The Files API: storing a file once for many Claude API requests**

The Files API is the part of the Claude API that stores your files. An app uploads a file a single time. Anthropic stores it and returns a file ID, a short identifier such as `file_011CNha8iCJcU1wXNR6q4V8w`. From then on, each request carries that ID in place of the whole file.

Consider a company app that answers employees' questions about the employee handbook, a long PDF. Without the Files API, the entire PDF travels with every question. With it, the handbook is uploaded once and each question goes out with the handbook's file ID. Because the ID is needed for every later request about the handbook, the app should keep it on its server.

Three properties of stored files shape how an app uses them.

First, a file ID reduces the size of a request but not its price. The API still gives Claude the whole handbook for each question, so the handbook counts as input tokens every time, exactly as it would if the app had sent the PDF directly.

Second, an uploaded file stays in storage until someone deletes it. In the Anthropic Python SDK, the call is `client.files.delete(file_id)`. Deletion is permanent, and a deleted file can't be recovered.

Third, an uploaded file can't be edited. When the company revises its handbook, there is no way to change the stored copy. The app uploads the revised PDF as a new file, and that new file has a file ID of its own.